**The `/teleport` hint in Claude Code cloud sessions**

The `/teleport` hint was added to cloud sessions in Claude Code 2.1.223, released August 6, 2026. It shows how to continue the cloud session locally, using the `--teleport` flag of the `claude` command followed by the ID of the session:

```
claude --teleport <session id>
```

Replace `<session id>` with the cloud session's own identifier.